Finding out whether a text column is all upper case, all lower case or mixed is one of several string checks in a data profile. The others measure minimum, maximum and average length, count empty strings, test whether values follow a format, and count values with leading or trailing whitespace. For a true/false column the checks are shorter: counts of true, false and null, plus the true rate. Both lists appear in the `/explore-data` skill of Anthropic's data plugin, in the anthropics/knowledge-work-plugins repository.